For data handling purposes, `/v1/messages/batches` carries the same status in two categories: it is not eligible for zero data retention (ZDR), and it is not eligible for HIPAA. The endpoint belongs to the Message Batches API, through which developers submit many Claude Messages requests for asynchronous processing at a 50 percent discount. Request and response data for a batch is stored for up to 29 days after the batch is created.